**`messages` while a turn is paused**

`messages` gains at most one new entry during a Resumable Messages turn (beta, Claude API): a single `assistant` message at the end of the list. The `content` of every paused response goes into that one message, so blocks from later responses join the earlier ones instead of starting a new message. Each resuming request pairs it with the newest resumption token. One exception applies: when the paused turn has no complete block yet, `messages` stays exactly as it was.